A single cost query can answer two questions for a Claude Console organization: which models the money went to, and how much code execution cost. The model shows up as a parsed `model` field, alongside others like `inference_geo`, while code execution is collected under `Code Execution Usage` in the description field. Looking in `/v1/organizations/usage_report/messages` would not help with the second question, because code execution is excluded there. The query that does both is `/v1/organizations/cost_report` with `group_by[]=description`, in the legacy Usage and Cost API.